**I always leave Slack open until Claude finishes, because I figure quitting kills the job. Can I stop doing that?**

Yes, you can close Slack. Tasks in Claude Tag, the feature in which Claude carries out work in your Slack workspace, run in the cloud, so Claude keeps working after you quit the app. Suppose you mention `@Claude` in a channel with a long request just before leaving your desk. Claude continues with the task while Slack is closed and posts the result in the thread where you asked. When you open Slack again, go to that thread to read the result or see how far Claude has progressed.